**Q: I assumed `managed-settings.json` is the master file in Claude Code, so its `cleanupPeriodDays` beats anything in `managed-settings.d/`. Right?**

It works the other way round. For a single value, such as `"model": "opus"` or `"cleanupPeriodDays": 7`, the file merged later replaces what an earlier file set. Claude Code merges `managed-settings.json` first and the `*.json` files in `managed-settings.d/` afterward, alphabetically, so the main file is the earliest one.

Suppose `managed-settings.d/20-security.json` contains this:

```json
{
  "cleanupPeriodDays": 7
}
```

The result is `7`, whatever `managed-settings.json` or `10-telemetry.json` set for that key, unless a file sorting after `20-security.json` sets it again. This replacement rule is for single values; lists such as `permissions.deny` combine instead.